One edit at the wrong time can cost you a pending review. Picture a developer who submits a connector for review and, before that request is settled, changes the OAuth app in a way that starts an app review. The connector request is canceled, and the developer has to make it again once the app's review is over. The pitfall belongs to sign-up from your connector, which offers **Continue with Claude** to people adding a connector and is part of the Signing in with Claude beta.